**Self-test: Claude model versions, migration guides and API updates**

Answer each item before reading the solution beneath it. A migration guide here means a Claude Platform document that explains how to move an application from a previous Claude version to one of the latest models.

**1. Match each model family (Claude Fable, Claude Haiku, Claude Mythos, Claude Opus, Claude Sonnet) to the version that its migration guide targets.**

Solution: Claude Fable and Claude Mythos go with 5.2, Claude Opus and Claude Sonnet go with 5.6, and Claude Haiku goes with 5.5.

**2. True or false: any two Claude models with the same version number are covered in one guide.**

Solution: False. On the "Migration guides" page, a single pair of models is handled jointly, namely Claude Fable 5.2 and Claude Mythos 5.2. Claude Opus 5.6 and Claude Sonnet 5.6 have matching version numbers, yet each is documented alone, and Claude Haiku 5.5 is documented alone too.

**3. An application runs on an earlier Claude version and its owner has chosen Claude Haiku 5.5 as the replacement. Name the document that covers this move.**

Solution: The "Claude Haiku 5.5 migration guide".

**4. Halfway through that upgrade, the owner wants to know what has been updated in the Claude API. Where is that recorded?**

Solution: In the Claude Platform release notes, which are the place to review API updates during a model migration.

**5. How many guides cover the five models from item 1?**

Solution: Four. One is shared by Claude Fable 5.2 and Claude Mythos 5.2, and the remaining three models have one apiece.